**Q: The reflection question at the end of the worksheet is just for the advanced group, isn't it? (Asking about the k12-lesson-differentiation skill, math.)**

No, it goes on all three tiers and is not optional for any of them. The math reference of Anthropic's k12-lesson-differentiation skill requires every worksheet to end with one open-ended reflective prompt. Its examples are "Explain your thinking" and "What strategy did you use and why?" The prompt is stored as `shared.reflect_prompt`. It must also be named in each tier's **Worksheet tasks** line in the teacher plan, because the reference treats a printed task that the plan never mentions as a failure.